**`Esc` at the root of agent view after backgrounding (Claude Code v2.1.218)**

`Esc` at the root of agent view, Claude Code's research-preview screen for background sessions, took on a new role in v2.1.218. After a user backgrounded a foreground session with `←`, agent view showed `Your conversation moved to the background` above the list, and `Esc` returned to that conversation instead of exiting to the shell. Double `Ctrl+C` remained the exit. If the conversation couldn't be reopened, Claude Code exited and printed a `claude --resume` command for it.